**How do I clear the Python warning in the `/claude-security` menu?**

Give the Claude Security plugin a `python3` at version 3.9 or later on your `PATH`, then start a new Claude Code session. With no `python3` on the machine, install Python 3. With an older one being picked up, put a newer `python3` first on `PATH`, since the plugin goes by the first one it finds. Confirm the result in a terminal:

```
python3 --version
```

Starting the new session is part of the fix. The plugin's tooling uses only the Python standard library.